**Can an older MCP client omit the standard headers?**

An older Model Context Protocol (MCP) client that sends no `Mcp-Method` or `Mcp-Name` header over Streamable HTTP can still be served, under two conditions: an older protocol version has been negotiated, and the server chooses to allow it, since the allowance is a MAY. On the new version there is no such leeway, because rejecting a request with a missing required header is a MUST. Conformance cases expect a 400 response with error code `-32001` when a valid body arrives without `Mcp-Method`. These rules come from SEP-2243, created 2026-02-04.